**Side by side: textbook SemVer and the Anthropic C# SDK's release policy**

Semantic versioning (SemVer) is the convention in which a release number has major, minor and patch parts, and a backward-incompatible change, one that can break existing callers, raises the major part. The Anthropic C# SDK, published as the `Anthropic` package for calling the Claude API from .NET, follows this convention generally but not absolutely. The table shows where the two agree and where they part.

| Kind of backward-incompatible change | Strict SemVer | Anthropic C# SDK |
| --- | --- | --- |
| An ordinary break that fits neither exception below | Major version | Major version |
| A break in library internals that are technically public but neither intended nor documented for external use | Major version | May be a minor version |
| A break that isn't expected to impact the vast majority of users in practice | Major version | May be a minor version |

The last two rows are the SDK's two exceptions, and they rest on different tests. The internals exception asks what the code was meant for: was it intended and documented for outside callers? The other exception asks about consequences: how many users will the change realistically touch? When nearly everyone is expected to be unaffected, the incompatible change is allowed to ship under a minor number.

Both rows say "may", so a change of either kind is permitted in a minor release rather than required to be in one. The exceptions sit inside a policy that takes backward compatibility seriously, with the stated goal that developers can rely on a smooth upgrade experience.